Claude Code routines, the automations that Anthropic introduced in research preview on April 14, 2026, run on Claude Code's web infrastructure. Anthropic states the consequence directly: "nothing depends on your laptop being open." A routine is configured once with a prompt, repo and connectors, and its runs are started by a schedule, an API call or an event.